# Self-check: four true-or-false statements about sessions on self-hosted Claude Managed Agents

Each statement describes a self-hosted Claude Managed Agents server. Decide whether it's true before reading the answer.

**1. An idle subagent thread no longer uses up any of the session's allowance.**
False. `limits.max_live_subagent_threads` (`CMA_LIMITS__MAX_LIVE_SUBAGENT_THREADS`) counts a thread until it's archived or terminated. A session that holds 25 idle threads is at the default limit of `25`, and its agent can't start another subagent. The setting accepts values from `1` to `4000`.

**2. An operator can let one session keep 20 dynamic workflow runs open.**
False. `workflows.max_open_runs` (`CMA_WORKFLOWS__MAX_OPEN_RUNS`) ranges from `1` to `10`, so its default of `10` is already the ceiling. When a session has that many runs open, the server refuses to start another.

**3. Turning off dynamic workflows can stop some agents from starting sessions.**
True. `workflows.enabled` (`CMA_WORKFLOWS__ENABLED`) decides whether agents can start workflow runs, and it defaults to `true`. With `false`, any agent that has workflows can't start sessions.

**4. A session can finish without ever using a sandbox.**
True, with the right setting. `scheduler.sandbox_claim` (`CMA_SCHEDULER__SANDBOX_CLAIM`) determines when a worker can start the session's sandbox. Under `tool_call`, that moment is the session's first tool call that needs the sandbox, so a session that makes no such call uses none. The default is `immediate`, which lets a worker start the sandbox as soon as the session is created and gives the first tool call the shortest wait.